Tomasz maintains websites for a regional theatre and its summer festival, both tracked in the web analytics platform Savri. The board has asked him which pages get read, which other sites send people over, and which countries the audience browses from. He wants to know whether Claude can fetch that for him.

The Savri Claude Connector has five tools for sites and traffic data, out of 15 in total:

```
savri_list_sites
savri_get_stats
savri_get_pages
savri_get_referrers
savri_get_countries
```

The board's questions line up with the last three: `savri_get_pages` for pages, `savri_get_referrers` for referring sites and `savri_get_countries` for countries. `savri_list_sites` lists sites and `savri_get_stats` retrieves stats. Savri states that Claude only accesses sites the user already has access to, so Tomasz needs access to both the theatre and festival sites in Savri.